**Q: Why did Anthropic build inference hooks? Didn't Claude Code already have hooks for inline enforcement?**

Claude Code did, and that was the limit of what existed. Until inference hooks launched in beta on August 5, 2026, native inline enforcement was confined to Claude Code's client-side hooks. Anthropic explained the need this way: security teams require every channel where employees can move sensitive data to pass through an inspection point their own team controls. Inference hooks, Anthropic's inline data loss prevention feature for Claude Enterprise, was presented as closing that gap. It lets the organization's server inspect prompts and tool call responses before they reach Claude, across surfaces including chat, Claude Code and Claude Cowork.